**Self-test: true or false about orchestration modes on the Claude API**

The statements concern Anthropic's Python example on `claude-opus-5-6`, where an orchestration mode makes delegation to parallel subagents, through a tool named Workflow, the default for a session.

**1. The Claude API has a dedicated parameter for the mode.**
False. Three documented pieces make it up: an effort level, a mode reminder sent as a mid-conversation system message (on models and platforms that support those), and standing consent in the orchestration tool's description.

**2. The full reminder accompanies every user turn.**
False. `MODE_ENTER`, the full text, is sent a single time, at the moment the mode is switched on.

**3. Nothing is repeated between switching on and switching off.**
False. A one-line refresher, `MODE_REFRESH`, returns after several user turns have gone by, and the example sets `TURNS_BETWEEN_REFRESHERS = 10`. The exit notice, `MODE_EXIT`, goes out once when the mode ends.

**4. The refresher is deliberately minimal.**
True. Its whole text is "Orchestration mode is still on. Use the Workflow tool; see its standing consent section." All three reminders are kept short: they change or confirm the mode and point to the tool description for the heavyweight instructions.

**5. Advice on how many subtasks to create belongs to the Workflow description.**
True. Granularity guidance for sizing the fan-out is one of four things that description carries. The other three are the opt-in rule, the standing consent that holds while the mode is on, and the quality patterns.

**6. The quality patterns are listed in the reminders.**
False. `MODE_ENTER` only refers to them. The verification wave, the completeness critic and multiphase sequencing are spelled out in the Workflow tool's description, which is the real behavioral contract.